# Timeline: how a Claude Code plugin's version number might evolve

The `version` field of a Claude Code plugin lives in its manifest, which must sit at `.claude-plugin/plugin.json` under the plugin root. The plugin-dev plugin's manifest reference states that Claude Code will not recognize a plugin without that file in the correct location. The field holds a string in semantic versioning format, three numbers written MAJOR.MINOR.PATCH, as in `"2.1.0"`. The stages below follow a hypothetical plugin, using the example values and meanings from the reference.

1. **`"0.1.0"`, initial development.** This is also the value assumed when the manifest does not specify `version`.
2. **`"1.0.0-alpha.1"`, alpha release.** This is the first of the three pre-release forms.
3. **`"1.0.0-beta.2"`, beta release.**
4. **`"1.0.0-rc.1"`, release candidate.**
5. **`"1.0.0"`, first stable release.** No pre-release suffix remains.
6. **`"1.2.3"`, a patch update to 1.2.** The middle number, MINOR, marks new functionality that is backward-compatible. The last number, PATCH, marks backward-compatible bug fixes.
7. **`"2.0.0"`, a major version with breaking changes.** The first number, MAJOR, marks incompatible API changes or breaking changes.

At the release-candidate stage, the manifest of a plugin named `code-review` would contain:

```json
{
  "name": "code-review",
  "version": "1.0.0-rc.1"
}
```

Backward compatibility separates the three numbers. MINOR and PATCH changes both preserve it, differing in whether they add functionality or fix bugs, while MAJOR is the number for changes that break it.